**Interview practice: scoping a refusal retry for a multi-cloud Claude product**

*Prompt to the candidate:* A product calls Claude through Amazon Bedrock and Google Cloud. Some requests return `stop_reason: "refusal"`, meaning that the model declined. Explain how you would scope a retry on a second model.

*A strong answer checks the platforms first.* Retrying a refused request on another model is stable on Amazon Bedrock and on Amazon Bedrock (bedrock-runtime). It is stable for Claude Models on Google Cloud in both the Google managed and the Anthropic managed version. Claude Platform on AWS, Microsoft Foundry and the Claude API share that status.

*It then confirms the models.* The supported set has twelve members. The three Opus models are `claude-opus-5`, `claude-opus-5-5` and `claude-opus-5-6`. The Sonnet pair is `claude-sonnet-5-5` and `claude-sonnet-5-6`, and Haiku has `claude-haiku-5-5`. Fable contributes `claude-fable-5`, `claude-fable-5-1` and `claude-fable-5-2`, and Mythos adds `claude-mythos-5`, `claude-mythos-5-1` and `claude-mythos-5-2`.

*It justifies writing the code.* A self-written retry fits when the product needs custom logic, or when the model offers no server-side fallback, which is true of Claude Haiku 5.5.

*It asks about exceptions.* The candidate should find out whether any request turns on Resumable Messages. Those requests use the procedure for refusals and fallback with Resumable Messages in place of a simple loop over models.

*It avoids overpromising.* A second model usually answers, but all of them may decline, and then the product shows its own message to the user.